`thinking` (`Thinking` in C# and Go) can be handled in exactly two valid ways on Claude Opus 5.6: leave the field out of the Messages API request, or give it the type `"adaptive"`. Adaptive thinking runs in both cases, so omitting the field doesn't switch it off. Less thinking comes from a lower effort level. In Python, the explicit form looks like this:

```python
client.messages.create(
    model="claude-opus-5-6",
    max_tokens=16000,
    thinking={"type": "adaptive"},
    output_config={"effort": "low"},
    messages=[{"role": "user", "content": "..."}],
)
```